The Context section of the `/commit-push-pr` command file, in Anthropic's commit-commands plugin, supplies the state of the git repository through three inline shell commands. Each is written as an exclamation mark followed by the command in backticks:

```
- Current git status: !`git status`
- Current git diff (staged and unstaged changes): !`git diff HEAD`
- Current branch: !`git branch --show-current`
```

The task that follows in the file begins "Based on the above changes", referring back to this context.